Claude in Chrome comes with example uses published by Anthropic. In one, Claude navigates an analytics dashboard, extracts the needed numbers and compiles a summary. In another, it reads the calendar, pulls context from email threads, flags which meetings need preparation and books rooms where they are missing. In a third, it visits competitor sites to pull pricing, features and positioning, which Claude Cowork compiles into a formatted PowerPoint comparison deck.